Founders whose applications were still under review received an email from Anthropic because the cohort they had applied to was full, and their applications went no further. Anthropic explained that it lacked room for additional members and encouraged these founders to apply once the next cohort begins taking applications. The program in question is Claude Startups, which serves early-stage founders building on Claude.